**Q: My Claude agent kicks off a deploy that takes ages. Can I ask it for something else in the meantime, or am I stuck until the deploy ends?**

You don't have to wait. Claude Managed Agents (in beta) has a feature called async tools for this case. Your client runs the slow custom tool, meaning a tool that your own code executes, in the background and keeps sending the agent messages while it runs. Say you ask a release agent to deploy a branch and then remember that the release note is due. With async tools, you ask for the draft in the same session while the deploy is still going. When the deploy finishes, your client sends its result to that session.